**Questions and answers: tokens and Google settings during EFS setup on Google Cloud**

Platforms setting up Enterprise Frontier Safeguards (EFS, beta; Preview on Google Cloud) to serve Claude to end customers make calls to both Anthropic and Google, and each side uses a different token.

*Which token do the Anthropic Admin API calls use?* They use an admin access token from the `ant` CLI, obtained after `unset ANTHROPIC_API_KEY` and `ant auth login --profile admin --admin`:

```bash
export ANTHROPIC_AUTH_TOKEN=$(ant auth print-credentials \
  --profile admin --access-token)
```

*Why did it stop working?* It is short-lived. A 401 error is the cue to run that `export` again.

*Which call goes to Google?* The `setPublisherModelConfig` request, which switches off Google's data retention and data sharing settings for one Claude model. Its bearer token comes from `gcloud auth print-access-token`.

```bash
curl "https://HOST/v1beta1/projects/PROJECT_ID/locations/LOCATION/publishers/anthropic/models/MODEL:setPublisherModelConfig" \
  -H "Authorization: Bearer $(gcloud auth print-access-token)" \
  -H "content-type: application/json" \
  -d '{
    "publisherModelConfig": {
      "claudeFeatureConfig": {"advancedAiEnabled": false},
      "dataSharingEnabledProvider": "MODEL_PROVIDER_UNSPECIFIED"
    },
    "updateMask": "claudeFeatureConfig.advancedAiEnabled,dataSharingEnabledProvider"
  }'
```

*How often do I send it?* Send it once for every combination of project, model, and endpoint where either setting is enabled. `HOST` and `LOCATION` match the endpoint, for example `aiplatform.us.rep.googleapis.com` with `us`.

*What is the risk of leaving a setting on?* Anthropic can retain that project's requests outside your bucket. The requirement covers every project you linked.

*Can anyone skip it, or should anyone wait?* New projects can skip it, because both settings are off from the start. Organizations using the Cyber Verification Program should ask their Anthropic account team before making a change.